**Q: New here. What do I need in order to move Claude Code work between my terminal and the cloud? And does a cloud task die when I shut my laptop?**

You need the Claude Code CLI, and it must be signed in to the same claude.ai account that you use for your cloud sessions. With that in place, you can start new cloud sessions from the terminal, or pull a cloud session into the terminal and continue it locally.

Closing the laptop doesn't end the task. A cloud session is a Claude Code session that runs on cloud infrastructure, so it persists after you close the lid. You can monitor it from anywhere, including the Claude mobile app.